**Comparison: ledgers and spending tools in business-pulse**

The business-pulse skill in Anthropic's small-business plugin reports an owner's cash position from the accounting ledger and adds spending data from other tools. The ledgers differ in what the skill reads from them.

QuickBooks supplies four items: cash balance, month-to-date revenue, outstanding receivables and overdue invoices. For Xero shops, the equivalent read covers cash position, receivables and the P&L (profit and loss) trend. Zoho Books supplies bank balances, invoiced revenue and overdue invoices. Because Zoho Books has no P&L endpoint, a Zoho shop's revenue line is invoiced revenue, and the report says so.

Four spending tools add outgoing money, each only if connected. Ramp and Expensify both report card spend and are both read-only, but they differ in detail. Ramp gives company card spend for the week plus the account balance, whereas Expensify gives last week's card spend plus any expenses missing receipts, so that spending surprises surface before the month-end scramble. Gusto looks ahead to the date and amount of the next payroll run, which the skill describes as the week's biggest cash commitment. TikTok Ads looks back at last week's ad spend, results and cost per result, which puts paid spend next to the sales it claims to drive.

One general rule governs failures across these tools: a single bad integration must never block the report, so Claude is told to record an error or empty result internally and continue. QuickBooks also has a fallback of its own. When the account is not connected, a sync is pending or the response is empty, the skill has Claude label the Cash section "n/a — QuickBooks unavailable" and carry on, neither retrying nor asking the user to reconnect.